Hana wants to see for herself that Claude's shell commands are being kept inside her project. She starts Claude Code in `~/my-app` with Bash sandboxing on, uses the Manual permission mode, and approves two `touch` commands, which create empty files:

```
touch notes.txt
touch ~/notes.txt
```

The first creates the file in `~/my-app`. The second fails with `Read-only file system` on Linux and WSL2, or `Operation not permitted` on macOS. Both passed the permission check, but her home folder is outside the folders that sandboxed commands can write to. With sandboxing off, the second command would have created the file in her home folder.

The outcome can differ in auto mode, where Claude Code can approve commands without asking. The sandbox blocks the same write, and Claude can then rerun the command outside the sandbox without asking her.